**Q: For a 510(k) device, I assume the clinical-trial-protocol skill only argues how the device resembles its predicate and leaves the differences out. Is that so?**

That is mistaken, because differences are required too. For a device on the 510(k) pathway, Step 3 of the clinical-trial-protocol skill (Anthropic's anthropics/healthcare repository) has the protocol list key differences from the predicate, the device it is compared with, and justify that they don't affect safety or effectiveness.

The similarities appear alongside them. The protocol names the predicate device or devices, the manufacturer and the predicate's 510(k) number (K-number). It then gives a substantial equivalence rationale on three grounds: similar intended use with an explanation of how, similar technological characteristics (materials, design, energy source), and similar performance data.